Silence is the symptom in a language-exchange app: the request to Claude succeeds, events flow through the loop, yet no translated text is printed. The developer copied a working loop from another file and placed it under a stream that comes from `->beta->messages`.

The copied code tests against the non-beta classes:

```php
use Anthropic\Messages\RawContentBlockDeltaEvent;
use Anthropic\Messages\TextDelta;

foreach ($stream as $event) {
    if ($event instanceof RawContentBlockDeltaEvent && $event->delta instanceof TextDelta) {
        echo $event->delta->text;
    }
}
```

Those imports are right for `$client->messages`. When the Anthropic PHP SDK streams through `->beta->messages`, the event and delta classes are different ones: they carry a `Beta` prefix and live in the `Anthropic\Beta\Messages` namespace. The `use` lines and the `instanceof` checks both have to name the `Beta`-prefixed classes. If the code also assembles the final message, its accumulator is created with `MessageAccumulator::forBetaMessages()`.